**Q: One project in my Compliance API listing had people messaging in it all day, yet its `updated_at` hasn't moved. It has `is_coordinated: true`. What does that flag mean, and is it related?**

It is related. In the response from `GET /v1/compliance/apps/projects` (List projects), `is_coordinated` is true when the project's conversations are remote sessions and false when they are chats. A true value affects three other fields:

- `updated_at` moves only when the project's own record changes. A message in one of its sessions does not move it.
- `is_private` is always true.
- `deleted_at` is always null.

Your project is behaving as expected. For a coordinated project, `updated_at` does not tell you when someone last sent a message in a session.